Write grants on `allowWrite` roots, and the denies beneath those roots, survive from one Windows session of Anthropic Sandbox Runtime (srt) to the next. The other access control entries (ACEs) a session added are taken away, with removal reference-counted in a per-user session DB across that user's concurrent hosts. If a session exits uncleanly, the following `initialize()` runs a crash-recovery pass to clean up. In the normal case the removal is done by `reset()`.